**Reading the rate limits of a single workspace**

To see which rate limits a particular workspace has on the Claude API, take that workspace's ID and place it in the path of a GET request:

```
GET /v1/organizations/workspaces/{workspace_id}/rate_limits
```

The ID fills the `workspace_id` segment, so the workspace is chosen through the URL path and not through a query parameter. This operation is named List Workspace Rate Limits, and its response describes the limits for the workspace you named.